The working folder is where contract to ledger extraction in Claude Cowork takes its inputs and leaves its results. Drag three kinds of files into one folder: the executed contract PDFs, the rev-rec (revenue recognition) intake template and the accounting policy memo. Then point Claude at that folder. Claude reads each contract and writes the populated intake sheet and the exception list back to the same place.